While importing bulk Claude output for a recipe website, Lukas hit a crash. His code assumed that a result without a message must hold an error, yet some lines had neither.

Those lines are normal in Message Batch results from the Claude API. Two result shapes consist of nothing but a `type` field: `BetaMessageBatchCanceledResult`, with `type: "canceled"`, and `BetaMessageBatchExpiredResult`, with `type: "expired"`. They carry no `message` and no `error`, because they state the reason that processing of the request was not attempted. In the `.jsonl` file they look like this:

```json
{"custom_id": "recipe-17", "result": {"type": "canceled"}}
{"custom_id": "recipe-52", "result": {"type": "expired"}}
```

Lukas should branch on `type` before reading other fields. For these two values he can note the `custom_id`, the ID he gave the request, to keep track of which recipes were never processed.